**Q: A colleague told me that in the Zoom Video SDK for Web a user's screen share can be ended without them choosing to stop, and that there's an event for it. True?**

Your colleague is correct. The event is `passively-stop-share`, and it fires when the current user is forced to stop screen sharing. The event-handling guide in the Zoom plugin for Claude gives `'PrivilegeChange'` and `'AnotherShareStarted'` as examples of reasons, without presenting them as the full list. A related event, `share-privilege-change`, fires when the share privilege changes and reports it in `payload.privilege`.

```javascript
client.on('passively-stop-share', (payload) => {
  console.log('Forced to stop sharing:', payload);
});

client.on('share-privilege-change', (payload) => {
  console.log('Share privilege:', payload.privilege);
});
```